**Target types and the matching rule for each**

Bundle targets in the Claude Tag API come in two types, and an audit matches each differently. A `slack_channel` target holds an `slch_` ID in `slack_channel_id` and matches that one channel. A `slack_workspace` target holds an `slws_` ID in `slack_workspace_id` and matches the workspace together with its channels. A Bundle, a named set of access such as connectors and repositories, can reach a channel by either route. The API is in beta and restricted to Claude Enterprise organizations.